An earlier release of self-hosted Claude Managed Agents won't match the commands of the Docker Compose quickstart, which starts a development stack on one machine. The remedy is to ask your Anthropic account team for the current release; a deployment that is already running moves to it through the upgrade procedure instead. You can tell from the archive's contents whether you have this problem: an archive holds an earlier release if it has no directory called `compose`.